**Got a stream object from a Claude Managed Agents session in C#. How do I loop over it and see whether a tool call is permitted?**

Iterate with `await foreach` over `stream.Enumerate()`. Each item wraps a concrete event in its `Value` property, so a `switch` on the type of `e.Value` picks the handler. The permission decision for a tool call is read from the item itself: `e.EvaluatedPermission?.Raw()` returns a string such as `"allow"`, `"ask"` or `"deny"`.

```csharp
using Anthropic.Models.Beta.Sessions.Events;

using var stream = await client.Beta.Sessions.Events.WithRawResponse.StreamStreaming(session.ID);
// Send the user message here.
await foreach (var e in stream.Enumerate())
{
    string? permission = e.EvaluatedPermission?.Raw();
    switch (e.Value)
    {
        case BetaManagedAgentsAgentToolUseEvent call when permission == "ask":
            Console.WriteLine($"{call.Name} is waiting for approval");
            break;
    }
}
```

This excerpt only prints. A complete loop also answers paused calls and decides when to stop. The API is in beta, under `client.Beta`.